**What do the "all" and "none" objects actually do for `web_fetch` URL sources in Claude Managed Agents, and which one applies by default?**

The default is "all". In the Claude Managed Agents beta API, `BetaManagedAgentsWebFetchURLSourceAll` means every URL from that source may be fetched:

```json
{"type": "all"}
```

Its opposite, `BetaManagedAgentsWebFetchURLSourceNone`, means the source contributes no URLs that may be fetched:

```json
{"type": "none"}
```

`BetaManagedAgentsWebFetchURLSourceUserInput`, the type that states whether URLs in the text of user messages may be fetched, is always one of these two objects. For user messages, then, the choice covers the whole source: either every URL in their text may be fetched, or their text contributes none.